Picture a workflow automation agent on a platform that lacks mid-conversation system messages. Its harness has no way to slip in a reminder when Claude Fable 5.2 goes quiet across many tool calls, so the request for updates has to live in the system prompt from the start. Anthropic tested a one-sentence instruction on that kind of task and found that it cut most of the long silent stretches. The sentence also covers harnesses that simply can't add a reminder. It reads: "Every few tool calls, give the user a one-line update on where things stand."